**Homebrew, WinGet, apt, dnf, and apk installs of Claude Code**

Homebrew, WinGet, apt, dnf, and apk installations of Claude Code do not auto-update by default, so you upgrade them manually. For Homebrew, run the command that matches the cask you installed:

```bash
brew upgrade claude-code
```

or

```bash
brew upgrade claude-code@latest
```

For WinGet, run:

```powershell
winget upgrade Anthropic.ClaudeCode
```